**Q: I'm on C# and a colleague's notes say `traces.maxContentBytes`. Same name for me?**

Not quite. That spelling is for TypeScript, Java, and PHP. In the Anthropic C# SDK, use `Traces.MaxContentBytes`. The option caps how much content each OpenTelemetry span holds in Full content mode, where spans include prompts and responses, and the default is 0.75 MB. Its base name is `traces.max_content_bytes`, with these language-specific forms:

| Language | Name |
|---|---|
| C# | `Traces.MaxContentBytes` |
| Go | `option.WithOpenTelemetryTracesMaxContentBytes()` |
| TypeScript, Java, PHP | `traces.maxContentBytes` |

When content exceeds the limit, the SDK shortens it and sets `anthropic.content.truncated` to `true` on the span.